**`CLAUDE_CODE_SKIP_FAST_MODE_NETWORK_ERRORS`**

`CLAUDE_CODE_SKIP_FAST_MODE_NETWORK_ERRORS=1` is the Claude Code setting that resolves the `/fast` message `Fast mode is currently unavailable` in sessions authenticating with a gateway-issued key. The situation arises when `ANTHROPIC_BASE_URL` points at an LLM gateway (an organization's proxy to the model provider) and `ANTHROPIC_API_KEY` contains a key that isn't in the format of an Anthropic API key. Claude Code then doesn't send the fast mode availability check, and unless an earlier successful check is cached, it treats fast mode as unavailable.

```bash
export CLAUDE_CODE_SKIP_FAST_MODE_NETWORK_ERRORS=1
```